**Q: `/install-github-app` in Claude Code stops at "Single sign-on authorization needed". I log in with `gh`. Fix?**

Refresh your GitHub CLI login with the `repo` and `workflow` scopes:

```bash
gh auth refresh -h github.com -s repo,workflow
```

When GitHub prompts for single sign-on, authorize the organization that owns the repository. Then go back to Claude Code and run `/install-github-app` again.

The warning appears because that organization enforces SAML single sign-on, and GitHub refused Claude Code's pre-setup access check since your `gh` token wasn't authorized for it yet. If you authenticate with a personal access token in `GH_TOKEN` instead, you authorize that token from github.com/settings/tokens with **Configure SSO**.